An engineer built a small bot that pings her team whenever someone changes a Claude Code agent's setup. One alert puzzles everybody: nobody edited that agent, though a colleague did attach an access policy to it that morning.

Her bot reads `ccr_agent_updated` from the Compliance API feed:

```
GET /v1/compliance/activities?activity_types[]=ccr_agent_updated
```

This activity records an update to a Claude Code agent's configuration, and it has a second trigger. When an auto-provisioned agent is promoted to a configured one, the activity is emitted with `updated_fields` set to `["is_virtual"]` alone. Promotion can come from an update request that targets the agent, or from binding an agent proxy profile (a named, reusable bundle of access policy) to it. The colleague's binding would explain the alert. The bot can label events carrying only `["is_virtual"]` as promotions.